**Decision guide: should a self-hosted Claude Managed Agents session get a Git repository?**

A session on a self-hosted Claude Managed Agents server can start with a Git repository cloned in its sandbox. Four questions settle whether to use that feature and how much access to grant.

*Is the material in a repository?* If it is not, skip Git. Files that live outside a repository are handled by moving data in and out of the session instead.

*Does the agent only need to read?* Code review and answering questions about a codebase are both good uses of an attached repository. When reading is all you want, list the host under `git.allowed_hostnames` in the server's settings file and omit `allowed_push_refs`, the setting that names pushable branches. Agents then have read-only access:

```yaml
git:
  allowed_hostnames:
    - github.com
```

*Should the agent's changes reach your team for review?* This is the other main use: the work lands on a branch that people can inspect. Add `allowed_push_refs` with an entry such as `refs/heads/agent/`. A trailing `/` covers all branches beneath that prefix, so `agent/fix-tests` is permitted and `main` is not.

*Does the workflow depend on a Git feature that agents lack?* Agents cannot use SSH or Git LFS, cannot push tags, and cannot delete branches. A release task that ends in pushing a tag, or a cleanup task that removes merged branches, cannot be completed by the agent.

One check applies whichever answers you gave. Anyone able to commit to the repository can instruct the agent through the skills in its `.claude/skills` directory, so find out who has commit access before attaching it.